Statistics about the work queue of an environment are available through a GET request in the Claude API. The caller supplies the environment's ID in the path and adds `stats` after the `work` segment:

```
GET /v1/environments/{environment_id}/work/stats
```

This endpoint is part of the beta Environments API, where it goes by the name Get Queue Statistics.